A webhook handler for the Claude API (beta) that sees `type: "session.budget_reached"` is looking at a budget-reached event for a session. The object names the session in `session_id` and places it with `organization_id` and `workspace_id`. It also includes `id`, a deprecated field that `session_id` replaces. The name of this event data type is `BetaWebhookSessionBudgetReachedEventData`.